**My TypeScript Agent SDK app sends several messages into one session. How do I tell which reply belongs to which message?**

Give each message an ID and look for it in the reply. An `SDKUserMessage`, the message type your app sends, has an optional `uuid` field. Claude Code echoes the `uuid` of the message a turn is answering in `user_message_uuid`, which appears on the turn's result (`SDKResultMessage`) and on certain reply frames. Comparing the two values matches the reply to what you sent.

The echo depends on you setting the field. Claude Code returns a `uuid` only if the message carried one, so set it on every message you want to match later. A message sent without a `uuid` produces a turn with no `user_message_uuid` to compare.